Business-to-business (B2B) companies that want to find leads and automate outreach from within Claude are the audience for one plugin in the claude.com marketplace. Its own listing says the service behind it joins three activities: prospecting, outreach, and campaign management. The pitch is that a user's whole sales pipeline runs inside Claude. That plugin is Seamless, from Seamless.ai, and its tagline reads "Find leads and automate outreach".